A novel-writing app has conversations that run for weeks, and the developer wants to move them to Claude Opus 5.6 midstream while changing a tool definition. The question is whether old reasoning in those threads will cause errors.

It depends on the model each thread started on. The prefix check on Claude Opus 5.6 verifies that the `system` prompt, `tools` and messages ahead of a returned thinking block haven't changed.

- **From Claude Opus 5.5, Claude Sonnet 5.5 or Claude Sonnet 5.6:** the check also covers thinking blocks produced before the switch, so the changed tool definition can fail against them.
- **From Claude Opus 5, 4.8, 4.7, 4.6, 4.5, 4.1 or Claude Sonnet 5:** an edit can fail only if the conversation already holds blocks from a model with preserved thinking, such as Claude Opus 5.6.

Sorting threads by their model history shows which ones are exposed.